**I'm reviewing a teammate's tool-calling agent that has thinking enabled. What should I check first?**

Look for three habits that every Claude API agent with thinking needs.

1. It reads content blocks by type. The code branches on `block.type` (`thinking`, `tool_use`, `text`), so a response without a thinking block causes no trouble.
2. It sends each response back whole. In Python that is `messages.append({"role": "assistant", "content": response.content})`, with thinking blocks included. Edited or rebuilt thinking blocks in a tool loop produce a 400 error.
3. It only adds to the message history. Preserved thinking ties each thinking block to what came before it, so earlier entries should stay as they are.